When the second turn of a Claude API message thread (beta) comes back with status 400, check two things in the request body. First, look for `system` or `tools`: these are sent once, when the thread is created, and their presence on a continue request is an error even if the value is `null`. Second, compare settings like `model`, `thinking` and `output_config` with the create request. If one of these fixed fields changed, the message names it and the error code is `thread_fingerprint_mismatch`.